**Q: Is there a rule of thumb by tool count for Claude's Tool access modes? I'm at roughly 20 tools, some daily and some rarely, and a colleague has well over 30.**

There is. For 10–30 tools with mixed usage, which describes you, the recommended mode is **Auto**, where Claude decides dynamically which connectors (connected services) to load based on what you're working on. For 30+ tools or multiple connectors connected, as with your colleague, the recommendation is **On demand or Auto**. On demand loads connectors only after Claude searches for the ones most relevant to the request, at the cost of a possible extra step.